The **Subdomain** field for a tunneled MCP server in the Claude Console takes a route name from the MCP tunnel's proxy config. MCP tunnels on Claude Platform are in research preview. The quickstart's config has one route:

```yaml
routes:
  echo: http://hello-mcp:9000
```

Its key, `echo`, is what goes in **Subdomain**, and `mcp` goes in **Path**. Together with the tunnel's domain, the two values give `https://echo.<your-tunnel-domain>/mcp`, the address at which Claude reaches the sample server.